A museum's digital manager sees that visitors rated the audio guide 3.5 on average and concludes that it is mildly liked. The synthesize-research skill in Anthropic's product-management plugin warns against stopping there. A 3.5 average, it says, "could mean everyone is lukewarm or half love it and half hate it."

The skill says survey analysis should look at the shape of responses, their distribution, and not just the average. A bimodal distribution, with lots of 1s and 5s, tells a different story than a normal distribution, with lots of 3s. The manager should therefore count how many visitors gave each rating and report those counts with the average. Reporting averages without distributions is one of the common survey analysis mistakes that the skill lists.